**Matching region and prefix on the `ant` command line**

A terminal request to Claude's US regional (CRIS) endpoint on Amazon Bedrock's `bedrock-runtime` needs a `us.` model ID and an AWS region that `us.` covers, such as `us-west-2`. With the `ant` CLI, the model ID is passed to `ant messages create` together with the token limit and the message. The region is assigned in front of the command, through `ANTHROPIC_BEDROCK_REGION`.

```bash
ANTHROPIC_BEDROCK_REGION=us-west-2 ant messages create --model us.anthropic.claude-opus-5-6 \
  --max-tokens 1024 --message '{role: user, content: "Hello, world"}'
```